Material markets change, and a job from two years ago was priced under different conditions, so an estimator needs to know the age of any past job used as a cost benchmark and weigh it accordingly. To make that possible, Claude is instructed to name the particular work orders behind a bid/no-bid recommendation, give their dates, explain why each one is comparable and flag how old they are. The instruction comes from the `customer-inquiry-intake` skill in the Claude for Manufacturing plugin.